`client.beta.compliance.review.cases.respond` is the Python SDK method for answering a Safety Case through Anthropic's Safety Cases API (beta). It takes the case's ID, a `determination` and, with `violation`, the `policy_categories`. The client here uses the admin key stored in `ANTHROPIC_ADMIN_KEY`, and the call returns the closed case, whose `status.type` is printed.

```python
client = anthropic.Anthropic(api_key=os.environ["ANTHROPIC_ADMIN_KEY"])

case = client.beta.compliance.review.cases.respond(
    "rvc_01Hq3Zt8KpWv5NcR2yLbXs7D",
    determination="violation",
    policy_categories=["cyber"],
)

print(case.status.type)
```